The Core Maintainer SEP review window, defined by SEP-3398 (accepted 2026-10-14), is the period in which Model Context Protocol (MCP) proposals, known as SEPs, get scheduled reviews. It opens 6 months before a specification release and closes at soft freeze, 2.5 months before release. It applies to Standards Track, Extensions Track, Process and Informational SEPs. Scheduled pre-reviews and formal reviews both happen inside the window, although submissions to the review queue are possible all year.